Zero data retention (ZDR) does not cover workflow runs in Claude Managed Agents, the beta feature in which an agent-written program runs many agents and combines their results. One exception exists: self-hosted Managed Agents under Legacy ZDR. Managed Agents sessions are stateful resources, and their transcripts persist until you delete them.